**Making Claude Code refuse to start without fresh organization policy**

Administrators who don't want Claude Code running on cached or absent server-managed settings can make the CLI wait at launch for a fresh fetch and quit when that fetch fails. The cost is a hard dependency on `api.anthropic.com`: if the network blocks it, users can't launch Claude Code, so check connectivity beforehand. A session that doesn't fetch server-managed settings is not held up. This fail-closed behavior comes from adding one key to the managed settings configuration:

```json
{
  "forceRemoteSettingsRefresh": true
}
```